A school principal is hiring a teacher and has decided that communication is one of the abilities she will assess. She is unsure how many questions to prepare for it and what kind they should be.

The interview-prep skill in Anthropic's human-resources plugin, from the GitHub repository anthropics/knowledge-work-plugins, specifies this in its question bank, the set of interview questions organized by competency. For each competency, Claude is to provide 2-3 behavioral questions, which take the form "Tell me about a time...", and 1-2 situational questions, which take the form "How would you handle...". It also provides follow-up probes. These two question types are what the skill's design principles call evidence-based interviewing.

For communication, the principal would therefore get two or three behavioral questions, one or two situational ones, and probes. Every other competency gets the same mix.